**Q: Server-side tool usage for a Managed Agents session: which field?**

The field is `server_tool_use`, found on `BetaManagedAgentsSessionUsage`, the session usage object in the Claude Managed Agents beta Sessions API. It reports cumulative server-executed tool usage across all turns of the session.

Its value is either a `BetaManagedAgentsServerToolUsage` object or null. That object is a cumulative count of server-executed tool invocations, broken down by tool. One condition applies: `server_tool_use` is optional and stays absent until server-tool tracking is available for the session, so a client should be ready for a usage object that lacks it.